# Team email: who does what before our upgrade of self-hosted Claude Managed Agents

**Subject: Assignments for the 0.20.0 upgrade on Kubernetes**

All of the work below has to be finished before the maintenance window.

**Access (Priya).** Two new teammates need to get in. Our Claude Console organization already has access to self-hosted Claude Managed Agents, so they sign in to the Claude Console and switch to it. If our partner team's organization lacks access, they request it from their Anthropic account team.

**Upgrade machine (Tomás).** Install `age` 1.4.0 or later, since the backup commands use it for encryption. Our database server is on major version 16, so install a version 16 `pg_dump` and confirm that it connects. The major versions have to match, or a restore can fail. The supported range is 16 or later.

**Images (Lena).** Extract the new `.tar.gz` archive, then build and push the images from it. Tag them with the archive's release number, 0.20.0. Please exclude the old sandbox image from the registry cleanup, because some existing sessions keep using it.

**Values files (Sam).** Copy the server values file, `cma-server-values.yaml`, to the top directory of the extracted archive. Do the same for each sandbox values file, including `cma-values.yaml`.

**Customizations (Sam and Lena).** We run the egress gateway, so the "Customized deployments" steps in Anthropic's upgrade procedure apply to us. Check whether we also use our own sandbox image, the Files API or a separate database role for migrations, since each of those calls for the same steps on Kubernetes.

Reply when your item is done.